Sign-in to a remote MCP connector keeps failing for staff at an engineering firm, and Microsoft Entra ID returns error AADSTS9010010. The identity administrator finds that the provider is rejecting the OAuth `resource` parameter.

Claude Desktop v4.29.0 (2026-10-27) addressed this for third-party (3P) deployments by adding `oauth.omitResource` to remote `managedMcpServers` entries, the administrator-defined MCP servers. The key is meant for an identity provider that rejects the `resource` parameter, which Entra ID can do.

Setting it comes with three requirements on the same entry:

- `oauth.clientId` must be set.
- `oauth.scope` must be an API scope.
- There must be exactly one sign-in server.

If any of these is missing, Claude Desktop does not load the server. The administrator should check all three before rolling the change out.